`SKILL.md` and `CLAUDE.md` are the two layers of instruction that ship with every plugin in Anthropic's Claude for Legal repository (anthropics/claude-for-legal):

```
<plugin>/skills/<skill>/SKILL.md
<plugin>/CLAUDE.md
```

The first file describes, step by step, what one specific skill does; the contributing guide calls it the "narrow, task-specific scaffold." The second holds the shared guardrails and the practice profile, and the guide calls it the "wide, plugin-level safety net."